Friday's launch of a new ceramics line is close, and Amara, who owns the studio, still has a blank email in Mailchimp. She wants a complete draft, yet she also wants to be the one who presses send.

The skill called `mailchimp-campaign-drafts`, included in the Mailchimp Skills – Automations.app plugin on the Claude marketplace, fits both wishes. Its listing states that it drafts Mailchimp newsletters, launches or promotional emails, and that a draft comes with four parts: a subject line, preview text, a body and a send-ready review checklist. The description ends with a firm limit: "Does not send."

Amara therefore adds the plugin to Claude, uses the skill to draft the launch email, and works through the checklist before Friday. Sending remains a separate step that the skill does not take for her.